Building test fixtures for an activity importer, a developer at a board game café chain writes one sample per event type in two variants: with an organization and without. She then searches older time windows for a real example of a member's consent event with no organization attached, and finds none.

The Compliance API Activity Feed (`GET /v1/compliance/activities`) won't return such a record. Consent activities, `user_consent_recorded` and `user_consent_revoked`, appear only when they have an `organization_id`. The rule holds no matter when the activity was recorded, so moving `created_at.gte` and `created_at.lte` further into the past brings back nothing without an organization.

She drops the organization-less variant for these two types. The importer still accepts a `null` `organization_id` elsewhere, since other activities, such as `account_deleted`, are not tied to an organization.